**How to use the hook features of Claude Code 2.1.84 and 2.1.85**

Hooks are handlers that Claude Code runs when a named event occurs. These steps cover four capabilities from releases 2.1.84 and 2.1.85.

**1. Limit when a hook runs.** From 2.1.85, a hook can carry a conditional `if` field written in permission rule syntax. To match only git commands run through the Bash tool, give the field this value:

```
Bash(git *)
```

Filtering this way reduces process spawning overhead.

**2. React to new tasks.** Use the `TaskCreated` hook, added in 2.1.84. It fires when a task is created through `TaskCreate`.

**3. Create worktrees over HTTP.** Release 2.1.84 gave the `WorktreeCreate` hook support for `type: "http"`. Have the endpoint report the path of the worktree it created through `hookSpecificOutput.worktreePath` in its response JSON:

```json
{
  "hookSpecificOutput": {
    "worktreePath": "/path/to/worktree"
  }
}
```

**4. Answer questions through your own interface.** `AskUserQuestion` is how a session asks the user something. Since 2.1.85, a `PreToolUse` hook can satisfy it by returning `updatedInput` alongside `permissionDecision: "allow"`. This is meant for headless integrations, meaning ones that run without the interactive terminal interface and collect answers in a UI of their own.

Check the installed version before relying on any of these. Steps 2 and 3 need 2.1.84 or later, while steps 1 and 4 need 2.1.85 or later.